**Withdrawing Claude's approval in Microsoft Entra**

The approval a tenant gives Claude for Microsoft Purview sensitivity label blocking (beta, Enterprise plans) stays in Microsoft Entra even after the tenant is disconnected in Claude. Taking it back is a job for an admin who holds the Cloud Application Administrator role or higher. It affects all Claude organizations connected to the tenant, not only one. In Entra ID > Enterprise apps, that admin switches the application type filter to All applications and finds the app whose Properties page has the "Delete" button to click. The app is named M365 Tenant Verification for Claude.